Whether Anthropic's example desk pet has a BLE connection to the Claude desktop app can be read from its face. Closed eyes and slow breathing mean that the bridge between the two is not connected, a state that the claude-desktop-buddy firmware calls `sleep`. Blinking and looking around mean that the connection is up and nothing urgent is happening, which is the state named `idle`.